**`"disabled"` compared with `"between_tools"`**

`"disabled"` is the Claude API thinking type that returns no thinking at any point in a tool loop, whether before the first call or after a tool result. `"between_tools"` matches it in producing no reasoning at either point. They differ after a tool result: with `"between_tools"`, progress updates come back with text, while `"disabled"` returns nothing in the way of thinking.